Web, desktop, and mobile are the three platforms a person may be choosing among when picking where to use an Anthropic product. Someone who is at a desktop computer for part of the day and on a mobile device for the rest may want a product that is usable in both places and on the web too. Claude Cowork is available on each of the three.